Root cause analysis with recommended actions is what a Grafana user receives after prompting about a service issue. To get there, logs and metrics are navigated, errors are identified and latency patterns are analyzed. Complex observability work is split into logical steps, with the reasoning and tool usage visible along the way. These investigations are performed by Grafana Assistant, which Grafana Labs built on Claude.